On Claude Platform, a progress update is a brief note that Claude writes between one tool call and the next. It reports what Claude found and what it does next. The audience is the person watching the agent, and the note is not reasoning. Supported models, including Claude Fable 5.2 and Claude Opus 5.6, write these notes, and an app can display them as a status line so that a long task doesn't appear stalled. The setting that makes their text visible is in beta and is offered only on the Messages API.